Who can archive or remove an incubating Model Context Protocol extension's repository? The core maintainers can, because they retain oversight of it. Routine decisions belong to someone else: the maintainers of the Working Group or Interest Group that the extension is tied to, a tie that is mandatory (MUST). These are the governance rules for experimental extensions in SEP-2133, the MCP proposal created 2025-01-21, which is now Final and kept as a historical record of the accepted design.